**Claude tries a tool and it does not work**

You ask Claude to save a file, Claude attempts to use the tool, and the attempt fails with no explanation. Look for errors in Claude's logs first. After that, confirm that the server itself builds and runs cleanly. A restart of Claude Desktop is the last thing to try in this sequence. These are the fixes for silently failing tool calls from a local MCP (Model Context Protocol) server, such as the Filesystem Server, connected to Claude Desktop.